"Vault" is the Claude Managed Agents (beta) term for a collection of credentials. A developer registers it one time and from then on refers to it by ID, including when creating a session that must authenticate to Model Context Protocol (MCP) servers. For those servers, the credential types are `static_bearer` and `mcp_oauth`. Because credentials live in vaults, no authentication tokens are provided when MCP servers are declared on the agent.